**How do I stop Claude Tag from jumping in unasked?**

*Proactive spend in one channel is higher than I want. Do I have to remove Claude from the channel?*

There's a setting for this. Turn off that channel's **Respond automatically** setting, and Claude stops starting work on its own there. Those self-started working sessions are what bill to your organization's usage balance under Proactive, the category on the Claude Tag analytics page for work Claude picked up before anyone addressed it.

The setting belongs to the channel, so change it in each channel where you want this. Claude's reading of a channel it belongs to isn't billed, so leaving it as a member doesn't draw from the balance for reading. Check the effect at `claude.ai/analytics/claude-tag`, which refreshes once a day.